Silent failures, in which an analytics agent gives a plausible but wrong answer that nobody challenges, are a problem for which Anthropic's data team says it has few mitigations. One of them, described in the June 2026 article "How Anthropic enables self-service data analytics with Claude," is a note on every response showing source tier, freshness and owner. When that note says "raw table, freshness unknown," the recipient should check the result before passing it upstream. The team calls the note a provenance footer.